**Q: I start Claude Code with `--add-dir` pointing at a shared folder that has plugin configuration. Does it pick up which plugins are enabled there, or ignore that?**

It picks it up on 2.1.45 or later. That Claude Code release, dated February 17, 2026, added support for reading two settings from directories added with the `--add-dir` flag: `enabledPlugins` and `extraKnownMarketplaces`. The release named those two keys specifically, so don't treat it as a promise about every other setting in the folder. An earlier change covered skills: version 2.1.32 (February 5, 2026) began automatically loading skills defined in `.claude/skills/` within `--add-dir` directories. Run `claude --version` if the plugin settings in your shared folder seem to have no effect.